Several rounds into tuning a Claude-based language-tutoring app, every new prompt beats the saved original outputs almost every time. The developer can no longer tell good changes from great ones and considers overwriting the saved outputs with the latest best.

This is saturation in a pairwise eval, where a judge model compares each variant's output with a frozen reference, a set of baseline outputs saved once to disk. When a variant reaches near 100% win rate against that reference, the metric stops discriminating. The remedy is to freeze that variant's outputs as a second reference and carry both win-rate columns forward. The original reference is not replaced. New tutoring prompts are then judged against both sets: the second gives a harder comparison, and the first keeps the meaning it had in earlier rounds.